**`groups_claim`: safe and unsafe values under a shared issuer**

`groups_claim` names the token claim that a self-hosted Claude Managed Agents server matches against the issuer entry's `roles`. When the identity provider has one `issuer_url` for all its customers, the claim's values must be held only by your own callers.

```yaml
# GitHub Actions
groups_claim: repository_owner_id
```

```yaml
# Google
groups_claim: sub
```

Google needs `sub` because its tokens have no groups. Don't use `email`: a personal account can have a company address.